**Q: How are costs forecast in the DCF guidance of Anthropic's initiating-coverage skill?**

Mostly as a share of revenue. In the discounted cash flow (DCF) guidance of the skill's valuation reference, part of the equity-research plugin in Anthropic's financial-services repository, COGS (cost of goods sold) is modeled as a % of revenue after analyzing historical margins. SG&A (selling, general and administrative expense) is often semi-fixed, so it is a % of revenue with scale effects. R&D, which the reference calls critical for tech/pharma, is also a % of revenue. D&A (depreciation and amortization) is instead based on capital expenditure assumptions. EBIT, earnings before interest and taxes, then follows:

```
EBIT = Revenue - COGS - Operating Expenses
```